**Q: We route Claude Code traffic through a proxy and want to group requests by session. Do we have to parse every request body for that?**

No, not since Claude Code 2.1.86. That release added an `X-Claude-Code-Session-Id` header to API requests, so a proxy can aggregate requests by session from the header alone, without parsing the body.

A second header is easy to confuse with it. Claude Code 2.1.84 had earlier added `x-client-request-id` to API requests, and its purpose is debugging timeouts. For grouping a session's requests together, read `X-Claude-Code-Session-Id`. When you are investigating a timeout, look at `x-client-request-id`.